**Q: Besides the backend, what can I pass to `make_options` in the merchant Agent SDK package? I mostly care about recording who staged a change.**

`make_options` in `merchant_agent_sdk`, part of Anthropic's commerce-agents repository, takes six arguments in addition to `backend`: `config`, `session_id`, `merchant_id`, `operator`, `max_turns` and `skills_dir`. The one you want is `operator`, because it is what the backend stamps on the changes that the conversation stages. `skills_dir` lets a project supply its own skills directory in place of the default `../skills`. The function returns the options for the Claude Agent SDK client together with the session's toolset.